**Worked example: reading an install prompt before clicking approve**

A developer finds a link in a repository that promises one-click setup of a local Model Context Protocol (MCP) server, a server installed by running a command on the developer's own computer. The MCP client follows SEP-1024, the Final proposal created on 2025-07-22, so clicking the link opens a consent dialog instead of starting the installation.

**The pause.** Nothing has executed yet. This is how SEP-1024 counters arbitrary code execution: a malicious command hidden in the configuration cannot run silently, because the client needs an affirmative approval first.

**The command.** The dialog displays the whole command and every argument. The developer can now see what the installation would actually do. SEP-1024 counts this visibility into installation commands as its benefit against supply chain attacks.

**The privilege request.** While reading, the developer notices that the command asks for elevated privileges. Because the request is on screen, the developer can identify it and reject it, which is the protection against privilege escalation that the proposal describes. The developer cancels, and the client does not proceed.

**The other ending.** The same developer, in a hurry, could have skimmed the warning and approved. The client would then have been free to run the command. SEP-1024 calls this residual risk user override, and it names two more: sophisticated obfuscation, where a command is crafted to appear legitimate, and implementation gaps, where a client gets the controls wrong.

As a Final SEP, 1024 is a historical record, and the current MCP specification holds the authoritative requirements.